**Reference: Tools in the Cashfree Connector for Claude**

The Cashfree connector links Claude with Cashfree, and its Claude marketplace listing shows 24 tools by name. The listing gives them in one alphabetical run. Here they are sorted into groups according to the subject that each name refers to.

*Payment links (four tools)*
- `create_payment_link`
- `cancel_payment_link`
- `fetch_payment_link_details`
- `get_orders_for_a_payment_link`

*Orders, payments and refunds (eight tools)*
- `create_order`
- `get_order`
- `get_order_extended`
- `get_payment_by_id`
- `get_payments_for_an_order`
- `get_payment_modes`
- `create_refund`
- `get_refund`

*Reports (four tools)*
- `generate_recon_report`
- `generate_summary_report`
- `get_report_status`
- `download_report`

*Settlements (six tools)*
- `get_next_settlement_date`
- `get_instant_settlement_rates`
- `get_on_demand_charges`
- `get_on_demand_daily_limit`
- `get_on_demand_eligible_funds`
- `get_on_demand_settlement_activation_status`

*Other tools (two tools)*
- `fetch_simulation`
- `get_merchant_free_trial_credits`

The names follow a visible pattern, since each one opens with a verb. Three begin with `create_`, covering orders, payment links and refunds. Two begin with `generate_`, and both concern reports. Two begin with `fetch_`, namely `fetch_payment_link_details` and `fetch_simulation`. One tool begins with `cancel_` and one with `download_`. The remaining fifteen begin with `get_`, and that set includes all six settlement tools, four of which share the longer prefix `get_on_demand_`.